Developers who want AI-powered code review inside Claude Code can get it from a plugin in the Claude marketplace. The reviews are powered by CodeRabbit, and the plugin carries the same name: CodeRabbit. A user starts a review from within Claude Code, either with a slash command or with a plain-language request such as "Review my code", and receives findings grouped by how severe they are.